**Briefing: the default below-level science student**

Teachers do not always have formative assessment data when they ask for a tiered lesson. The science reference for `k12-lesson-differentiation`, a skill in Anthropic's k12-teacher-skills repository, supplies an assumed below-level profile for that case.

**Who is assumed.** The default student can observe the phenomenon but cannot yet name its mechanism, which the reference calls "perceptual access without explanatory language." This student likely holds at least one common misconception for the lesson's disciplinary core idea (DCI). The student can produce an observation but needs structure to connect it independently to a model or to a CER (claim, evidence, reasoning) response. The proximate conceptual prerequisite may not be secure.

**What the student receives.** The primary scaffold is the sensemaking conflict frame, "I thought ____ but I observed ____". Supports follow a set order: structured observation prompts come first, misconception-surfacing sentence support comes second, and a CER frame comes third. The content of the explanation is not pre-scaffolded.

**When the gap is larger.** If the inferred gap is wider than one within-band conceptual step, Claude is told to flag it in the lesson plan's Next Steps block, noting that Tier 2/3 support may be needed beyond lesson-level differentiation.

**How the assumption gets checked.** Once the default tiered plan exists, the skill has Claude ask for notes from the last lesson: observation notes, CER samples or exit ticket results. Such evidence can confirm which misconception is active and show whether the difficulty lies between observation and representation or between representation and explanation, which shifts where the scaffold focuses. The reference's view is that this data meaningfully sharpens the default approach in science and rarely inverts it.